Answers given in the cold-start interview of the legal-builder-hub plugin (anthropics/claude-for-legal) can all be revised afterwards. For a quick change, the interview's closing note points to editing the configuration by hand, which is possible because it is kept as plain, readable text. The file to open is `~/.claude/plugins/config/claude-for-legal/legal-builder-hub/CLAUDE.md`.